**Comparing the `_query` and `_act` Tools of the Kick Plugin for Claude**

Most tool names in the Kick plugin for Claude carry one of two suffixes. Query tools end in `_query`, and action tools end in `_act`. Setting the two groups side by side shows which accounting subjects are named in both and which are named in only one.

Five subjects have a matching pair:

| Subject | Query tool | Action tool |
|---|---|---|
| Transactions | `transactions_query` | `transactions_act` |
| Categories | `categories_query` | `categories_act` |
| Classes | `classes_query` | `classes_act` |
| Counterparties | `counterparties_query` | `counterparties_act` |
| Rules | `rules_query` | `rules_act` |

Four more query tools for accounting data round out that group: `financial_accounts_query`, `accounting_query`, `opening_balances_query` and `journals_query`. On the action side, transactions get two additional tools with longer names, `transactions_transfer_matches_act` and `transactions_document_links_act`, which brings the `_act` group to seven.

The plugin also has query tools for subjects beyond the core accounting data. These are `documents_query`, `entities_query`, `activity_query`, `tasks_query` and `reports_query`.

Three tool names follow neither suffix. One is `documents_download`, which sits alongside `documents_query` as the second tool for documents. The other two are the context tools, `context_browse` and `context_resolve`.